**Worked example: preparing the environment for automated Claude Code runs**

A team automates Claude Code in non-interactive mode (the `-p` flag) and also drives it through SDK code that creates its own MCP server, `inventory`, with a tool named `lookup`. Shared conventions live in a second directory passed with `--add-dir`. The launch shell sets three variables:

```bash
export CLAUDE_AGENT_SDK_MCP_NO_PREFIX="1"
export CLAUDE_AUTO_BACKGROUND_TASKS="1"
export CLAUDE_CODE_ADDITIONAL_DIRECTORIES_CLAUDE_MD="1"
```

**Tool names.** Tools from SDK-created MCP servers normally carry an `mcp__<server>__` prefix, which gives `mcp__inventory__lookup`. The first export drops the prefix, and the tool is simply `lookup`. This variable is for SDK usage only.

**Slow steps.** The second export force-enables automatic backgrounding. A subagent that has run for roughly two minutes moves to the background, unless Claude queued a tool call such as a file edit behind it; that subagent completes in the foreground before the queued call begins. Long MCP tool calls in non-interactive mode are also backgrounded automatically, provided the team runs Claude Code v2.1.212 or later.

**Shared conventions.** Without the third export, the `--add-dir` directory would contribute no memory files. With it, Claude Code reads `CLAUDE.md`, `.claude/CLAUDE.md`, `.claude/rules/*.md` and `CLAUDE.local.md` from that directory.

**Directory drift.** If the team also wants each shell step to start from the same place, `CLAUDE_BASH_MAINTAIN_PROJECT_WORKING_DIR` returns Claude Code to the original working directory after every Bash or PowerShell command. Its scope is the main session.